The Productivity plugin is an optional part of the "Write in my voice" workflow in Claude Cowork, which builds a writing profile saved as the `/my-voice` skill. The plugin contributes `/memory-management`, so Claude can save what it learns about how someone works. If an admin manages plugins and Productivity isn't available yet, the step can be skipped. The starting prompt, "Read my sent messages and tell me about my tone and writing style," works without the plugin.